How does a field the OpenAI SDK has never heard of reach Claude? It travels as an additional entry in the request body. That is the route for enabling thinking through Anthropic's OpenAI SDK compatibility layer on models outside the default-on group (Claude 5 and later, Claude Mythos Preview). In Python, with `client` as an `OpenAI` client whose `base_url` is `https://api.anthropic.com/v1/`, the argument that carries it for Claude Sonnet 4.6 is `extra_body`:

```python
response = client.chat.completions.create(
    model="claude-sonnet-4-6",
    messages=[{"role": "user", "content": "Is 391 prime?"}],
    extra_body={"thinking": {"type": "enabled", "budget_tokens": 2000}},
)
```